Farah's manufacturing company is on the Enterprise plan, where an Owner delegated much of Claude's Slack administration to her through the **Claude Tag Admin** permission. A purchasing channel with a guest consultant wants Claude's complete setup, but Farah can't apply that choice herself. She also can't return another channel to following its workspace.

The limit is built into Claude Tag's **How should Claude work in channels with guests** setting. An Owner or a Claude Tag admin can choose **Restrict**, where Claude doesn't reply, or **Channel only**, where it replies with access limited to the channel's own setup while a guest is present. Only an organization Owner can choose **Full access** or set a scope, such as a workspace or channel, back to **Inherit**.

Farah can set **Channel only** on the purchasing channel's **Advanced** tab today and ask an Owner for the other two changes.